On a Mac, uninstalling Claude for Outlook happens in a web browser, and the steps differ from those for Outlook on Windows and Outlook on the web, since the place of removal depends on the Outlook client. Go to https://aka.ms/olksideload, which opens the Add-Ins for Outlook dialog. Removing Claude from that dialog is the route for Outlook on Mac.